Many calls that the Claude API restricts from `limited` networking cloud sandboxes still go through for a time, which gives teams on Claude Managed Agents (beta) a window for migration. A sandbox script that calls the Messages API with a second organization's key is among the calls covered by that window. "Many" is not "all", so the window doesn't cover every restricted call. The work of moving affected calls out of the sandbox should be finished before December 14, 2026.